**Q: My project's in a rut. As I understand the bio-research plugin's exercise for this, you loosen one commitment at a time and keep the other two. Have I got that right?**

You have. The Unfixing Exercise is Phase 8 of the Parameter Fixation Strategy reference in Anthropic's bio-research plugin, and it is meant for escaping a rut. After describing the over-constrained project, you make three tries. First, unfix the system while keeping question and tool, and consider other systems you could study. Second, unfix the tool while keeping system and question, and consider other methods. Third, unfix the question while keeping system and tool, and consider other questions. The evaluation is a single test: if any unfixed version seems better than the original, the reference concludes that you over-constrained the project.